**Q: I'm an organization owner in Claude for Government. I can switch on Block automatic updates, so I assumed I could lock it as well. Why can't I?**

An organization owner can turn on **Block automatic updates** on the Config page for their own organization, but that role can't lock it. Ask a tenant administrator to turn the setting on and lock it, so that no level below theirs can turn Claude Desktop updates back on.

The Config page setting is one of two steps for an agency that distributes Claude Desktop updates itself on macOS and Windows. The other is adding `disableAutoUpdates` with the value `true` to the configuration profile of each device that should stop updating.